"They're all important," says Gil, who owns a heating and cooling firm, when asked how much hands-on experience should count against leadership experience. He can't put numbers on either.

The hiring-screener skill in Anthropic's Small Business plugin needs those numbers, because the scored should-have criteria in its rubric carry weights totaling 100. It tells Claude to make the owner state the trade-off explicitly, since the owner is making it either way. The method is a direct either-or question, and the skill's example is: "If one candidate has five years of commercial rooftop work and no supervisory experience, and another has two years plus three years leading a crew — who do you want in the room?" According to the skill, the answer sets the weights faster than any abstract discussion. If Gil picks the crew leader, he has shown that supervision deserves real weight.